Anthropic's memory import page, claude.com/import-memory, says that users can try Claude on the free plan and import their memory when they are ready. Memory import here means bringing preferences and context from another AI provider into Claude. The invitation appears under the heading "Your AI should know you from day one" and asks users to see for themselves.